**A conversation about Claude Mythos Preview and programmatic tool calling**

*Two engineers are planning a research assistant in which Claude writes code that calls their search tools inside a code execution container, the pattern known as programmatic tool calling.*

**Ines:** Our account is on Microsoft Foundry (hosted on Anthropic). Does the feature exist there?

**Tomas:** Yes. The Messages API offers it on four platforms: the Claude API, Claude Platform on AWS, Claude Models on Google Cloud (Anthropic managed), and Microsoft Foundry (hosted on Anthropic). We need the code execution tool at `code_execution_20260120` or later.

**Ines:** I wanted to try it with Claude Mythos Preview.

**Tomas:** Foundry doesn't list that model for this feature. The Claude API is the single platform that does, so a Mythos Preview experiment means calling the Messages API there.

**Ines:** Would Google Cloud be any different from Foundry?

**Tomas:** No. The Anthropic-managed Google Cloud offering and the Anthropic-hosted Foundry offering have the same 18 models. Take the Claude API's list, remove Claude Mythos Preview, and you have theirs.

**Ines:** So the other Mythos models stay available to us.

**Tomas:** Claude Mythos 5.2, Claude Mythos 5.1 and Claude Mythos 5 are all on the shared list, so any of them works on Foundry.

**Ines:** Could we build the assistant as a Managed Agent instead?

**Tomas:** Not with this feature. Programmatic tool calling isn't available in Managed Agents. It comes through the Messages API, and only on select models.

**Ines:** Then production runs Claude Mythos 5.2 on Foundry, and the Mythos Preview trial runs on the Claude API.